A marketing team's campaign agent has begun editing the wrong ad groups through an MCP gateway, and the on-call developer needs it to stop presenting itself to that gateway. He also wants to know how soon the cutoff is complete.

With self-hosted Claude Managed Agents, the agent proves who it is through agent identity tokens: short-lived JWTs the server signs anew for every tool listing or tool call. There are two ways to stop an agent's tokens. Remove the MCP server entry from the agent, or archive the agent.

Neither step cancels a token that has already gone out. Such a token remains valid until the time in its `exp` claim, which is at most 5 minutes by default. The developer should therefore allow for that window, because whoever holds a sent token can act as the agent at the token's audience until it expires.